**Which URL to use for each Zoom OAuth step**

A developer debugging a redirect mismatch in a Zoom Team Chat integration should check that each OAuth step goes to its own endpoint, according to the troubleshooting guide in the partner-built Zoom plugin for Claude (knowledge-work-plugins repository, Anthropic). The two must not be mixed up:

- token exchange: `https://zoom.us/oauth/token`
- authorize: `https://zoom.us/oauth/authorize`

The guide's wording for this check is "Keep endpoint split correct".